The must-remember rules of the Zoom plugin's `ui-toolkit/web` skill set two setup requirements for the Zoom Video SDK UI Toolkit. One is to always use React 18, not 17 or 19. The other is to always import the toolkit's CSS file, which the skill's minimal example does with this line:

```javascript
import "@zoom/videosdk-ui-toolkit/dist/videosdk-zoom-ui-toolkit.css";
```

The skill's installation note adds that React support depends on the UI Toolkit version and advises checking the installed package's peer dependencies.